**Publishing documents from a Claude conversation: grtwo-docs**

grtwo-docs is a plugin listed in the Claude marketplace on claude.com, at https://claude.com/marketplace/plugins/grtwo-docs. Its purpose, according to the listing, is to let a person publish and manage shareable documents directly from Claude. The work takes place inside the chat, so the user does not leave the conversation in order to turn content into a link.

Two input formats are named for publishing. One is Markdown, a plain-text notation that marks headings, lists and emphasis with simple symbols. The other is HTML, the markup language of web pages. Content in either format becomes a grtwo-docs link, and that link is one of two kinds, public or restricted. The result of the operation is described in one sentence: "Each publish returns a URL you can share." A user who publishes three documents therefore receives a URL on each of the three occasions.

Access depends on two conditions. The first concerns sign-in. The plugin connects with OAuth, a standard by which a person authorizes one application to work with an account held at another service, and the account used for this connection is the user's own grtwo-docs account. The second concerns the plan: the marketplace entry states that grtwo-docs requires a Pro or Pro Plus subscription. Both the OAuth connection and the subscription apply to anyone who wants to publish Markdown or HTML through the plugin.